Full page-by-page templates and formatting rules for an earnings update report live in a file called `report-structure.md`. Claude is pointed to that file when it reaches the point of writing the report, which is meant to run 8-12 pages and to be built with the DOCX skill. This instruction is Step 13 in the workflow of the earnings-analysis skill, which belongs to the earnings-reviewer agent plugin in Anthropic's anthropics/financial-services repository.